While onboarding a new hire, team lead Hassan writes a cheat sheet of Claude Code commands. Half of them fail on the company setup, where `CLAUDE_CODE_DISABLE_FEATURE_FLAGS` stops Claude Code from fetching the feature flags that Anthropic uses to turn features on.

With fetching off, these don't run:

- `claude import` and `/import`
- `/skill-doctor`, along with its report in the `/plugin` **Stats** tab
- `/big-bets`, `/claude-approvals`, `/eval-builder`, `/access`, `/project` and `/tags`
- ultrareview
- `/notifications`, and previews through `showNotificationPreviews`
- `/restart` on Pro, Max and Ultra plans

`/ship` and `/steward` are unavailable too, with an exception: they work on Claude Code v2.1.331 or later on a third-party provider or in a Claude apps gateway session.

Hassan can drop these from the sheet or ask for fetching to be turned back on.